**Managed `model` and `fallbackModel` keys in Claude Code**

The `model` key in Claude Code managed settings sets a default, not a restriction. A developer can change it with the `--model` flag, the `ANTHROPIC_MODEL` environment variable or the `/model` command. To limit the choice, an administrator deploys `deniedModels`, or deploys `availableModels` together with `enforceAvailableModels` so that the model picker's Default option is covered. The managed `fallbackModel` key behaves similarly: `--fallback-model` changes it, and either `deniedModels` or `availableModels` limits what a developer can pick.